Getting analytical answers from data held in ClickHouse Cloud is one stated purpose of connecting Claude to it. The method is SQL, limited to read-only queries run against the user's data. This capability belongs to the Claude Code plugin named ClickHouse, and the claim that the answers are "instant" comes from that plugin's marketplace listing.